**Questions and Answers: Build Dependencies for Zoom Video SDK Projects on Linux**

The answers below reflect the `video-sdk/linux` skill in the partner-built Zoom plugin, which covers a bot project and GUI quickstart templates.

*Which toolchain versions does the bot's CMakeLists.txt template require?*
It declares a minimum CMake version of 3.10 and sets `CMAKE_CXX_STANDARD` to 14, meaning C++14.

*How does the template find GLib?*
It loads PkgConfig as a required package and then calls `pkg_check_modules(GLIB REQUIRED glib-2.0)`.

*What is the executable linked against?*
The link list holds `videosdk`, the GLib libraries (`${GLIB_LIBRARIES}`), `pthread`, `z` and `lzma`.

*What commands compile and start the bot?*
`cmake -B build` creates the build directory, and `make` is run inside it. The binary is then launched from `bin`, once the SDK's library folder is on the library path:

```bash
cd bin
export LD_LIBRARY_PATH=$LD_LIBRARY_PATH:../src/lib/zoom_video_sdk
./ZoomVideoSDKBot
```

*Does the Qt quickstart, `videosdk-linux-qt-quickstart`, build the same way?*
It has its own packages and exports a different variable, `Qt6_DIR`, before CMake runs:

```bash
sudo apt install -y qt6-base-dev qt6-tools-dev libasound2-dev cmake

cd videosdk-linux-qt-quickstart/src
mkdir build && cd build
export Qt6_DIR=/usr/lib/x86_64-linux-gnu/cmake/Qt6
cmake .. && make -j$(nproc)

./run_qt_demo.sh
```

*Can the Qt demo start on a server or on a remote machine?*
Yes. Prefixing the script with `QT_QPA_PLATFORM=offscreen` suits headless servers, and `QT_QPA_PLATFORM=wayland` selects Wayland. For X11 forwarding, connect with `ssh -X user@host`, set `DISPLAY` (the skill's example value is `:10.0`), and run `./run_qt_demo.sh`.